**`proven_after_check`**

`proven_after_check` is an optional field, boolean or null, on the `claude_directory_domain_checked` activity of the Compliance API (`GET /v1/compliance/activities`). It says whether the domain name the organization added is proven after this check. It can differ from `result`, the finding of the check itself, because a name that an earlier check proved can stay proven when this check does not find the proof.

```json
{
  "type": "claude_directory_domain_checked",
  "domain": "example.com",
  "result": "not_proven",
  "proven_after_check": true
}
```